Before scanning a third-party dependency or an unfamiliar repository for vulnerabilities from Claude Code, Anthropic suggests putting the entire session inside sandbox-runtime, found at github.com/anthropic-experimental/sandbox-runtime. The reason is that the Claude Security plugin brings no isolation with it. Its scans and fixes use the user's own permissions, and the directory's `CLAUDE.md`, `.git/config`, and `.claude/` settings and hooks take effect as they normally would. The plugin therefore suits a user's own repositories, where the question is which bugs the code contains rather than whether the code is trying something.